Voice mode in the Claude apps works in turns. Claude listens, pauses to think, and then responds. In announcing on July 23, 2026 that Claude Opus and Claude Sonnet had joined Claude Haiku in voice mode, Anthropic said that Claude asks follow-up questions and builds on the user's thinking rather than handing over an answer.